The order of cost levers on the Claude API is free wins first and tradeoffs last. Free wins (prompt caching, input-token, loop and output-token hygiene, batch processing) cut spend with no loss of output quality. Tradeoffs (budgets, effort, model choice, multi-model architectures) change what the model can do. The sequence matters because overshooting on a tradeoff costs quality that the free wins never touch.